**The `jira-api` skill's request basics**

The `jira-api` skill belongs to the Jira plugin in Anthropic's GitHub repository anthropics/claude-tag-plugins, and it includes an endpoint reference for the Jira Cloud REST API. Every request in that reference goes to `${JIRA_BASE}`, which stands for the URL of your Jira site, such as `https://your-domain.atlassian.net`. Requests carry these headers:

```
Authorization: Basic <base64(email:api_token)>      # curl -u handles this for you
Accept: application/json
Content-Type: application/json                      # on any request with a body
```

The first two go on all requests, while `Content-Type` is sent on any request that has a body.